**Q: We already teach from OpenSciEd at my school. If I ask Claude for a plan, am I just going to get a reworded version of a lesson I already own?**

The instructions rule that out. Anthropic's `k12-lesson-plan-creation` skill labels a teacher "OSE-confirmed" when the conversation shows signs of the OpenSciEd (OSE) curriculum. Because that teacher already has the curriculum, the skill's science reference tells Claude to write a distinct lesson that complements it, and not to replicate or lightly adapt any OSE lesson. Claude uses the OpenSciEd materials in the Learning Commons Knowledge Graph to understand which phenomenon, practices and routines OSE uses for the standard. It then designs an original investigation and discussion sequence that covers the same three-dimensional learning differently.